Imagine that an Owner picked a 180-day lifetime when a Claude Enterprise MCP tunnel was installed, and nobody acted before those days ran out. Requests now fail, because the credential that lets a tunnel client connect to the tunnel and receive its requests has expired. The other available lifetimes, 90 and 365 days, end the same way. Upkeep calls for an Owner to create a fresh one and for you to swap it in. The credential that needs this replacement is the connect token.